**Will the tests run on a bot's pull request?**

Noor, a QA lead, wants a lint step added to the CI pipeline and would like to hand the chore to Claude in Slack. She has two doubts: whether Claude may touch workflow files at all, and whether her tests will start on a pull request that no person opened.

With Claude Tag, both work in a repository granted **Read and write**. Claude, acting as the Claude GitHub App, can edit files under `.github/workflows/` and open a pull request with the change, as it would for any other file. It also triggers `push` and `pull_request` GitHub Actions workflows by pushing a branch or opening a pull request, the same way any other author does.

Noor names the repository and describes the lint step. If the repository were **Read-only** in that channel, Claude couldn't push or open the pull request.